# Troubleshooting: connector sign-in opens `/authorize` on the MCP server's own host

**Applies to:** MCP servers that require authentication and are used as custom or directory connectors in Claude on claude.ai or the desktop app.

**Symptoms.** During sign-in, the browser lands on `/authorize` at your MCP server's hostname and fails there. Alternatively, Claude reports "Couldn't reach the MCP server" although the MCP endpoint is reachable. Both can come from OAuth discovery, the lookup of your authorization settings that Claude performs before it connects.

**Why the browser goes to that page.** Claude tries to read your RFC 9728 protected resource metadata, the document that can name your authorization server. If the read fails, Claude falls back to treating the MCP server's origin as the authorization server, and it opens a sign-in page that your server doesn't have.

**Cause 1: no pointer and no documents.** Look at your `401` response for a `WWW-Authenticate` header with a `resource_metadata` pointer. When it is missing, Claude looks for protected resource metadata and authorization server metadata at the standard `/.well-known/` paths on the MCP origin. A `404` there, with no other pointer provided, leaves the authorization server undiscoverable.

**Cause 2: a layer in front of the application interferes.** A proxy or hosting platform can rename the `WWW-Authenticate` header, drop it, or answer `403` on the `/.well-known/` paths before your application receives the request. Your code can be correct while the deployed response is not.

**Check.** Inspect the deployed edge with `curl` from a public network, and not with a tool that runs inside your platform:

```bash
curl -i https://your-server.example.com/.well-known/oauth-protected-resource
```

A `403` that your application did not produce points to the second cause.